**Our client library targets several Claude setups. When a self-expiring reminder isn't possible, what should it degrade to?**

The preferred form is a turn-scoped system message, with `clear_at: "next_user_message"` and the beta header `mid-conversation-system-clear-at-2026-08-21`, which the Claude API clears at the next user message. Two fallbacks cover the other setups:

1. **The header isn't sent, but the model accepts system messages.** Send a plain `role: "system"` message and leave it in place.
2. **The model accepts no system messages.** Put the reminder in a text block in the user message.

The first fallback has a cost. A plain system message never clears, so reminders pile up if you send them repeatedly. You can't tidy them afterward on models with preserved thinking, because deleting or rewording one makes the thinking after it invalid.